**We already change effort from turn to turn in our Claude tutoring app without losing the cache. Now someone proposes disabling thinking as well. Do those two coexist?**

They may not. What you're using is per-message effort, which varies effort between user turns while keeping the cached prefix. The settings that turn off thinking, or turn off only up-front thinking, may not combine with it. Check the current per-message effort documentation for the Claude API, which says which settings combine, before you design around having both. Confirm separately that your model accepts a thinking-off setting, since some Claude models accept it at some effort levels and others reject it. If the combination is allowed, run your eval, because either thinking setting can cost quality.